**Q: My Managed Agents webhook got turned off with "resolved to an invalid address". The URL is valid HTTPS, so what's invalid?**

The problem is the IP address behind the hostname. When Anthropic connects to deliver an event and the URL resolves to a non-public IP, the endpoint is disabled right away, and `disabled_reason` is set to:

```
auto-disabled: endpoint URL resolved to an invalid address
```

Because the check happens at connect time, what counts is where the name points when a delivery is attempted. A webhook URL must use HTTPS on port 443 with a publicly resolvable hostname. Point the name at a public address, then re-enable the endpoint from the Console. Events emitted while it was disabled won't be resent.